**Q: New to this. The Transcripts tab in the claude-api skill's full eval report shows raw JSON where my Claude app called a tool. Is that how tool calls are supposed to look?**

No. In a correctly written trace (the saved record of a conversation), the system prompt appears as a collapsible card, user and assistant turns appear as distinct bubbles, and tool calls and tool results get their own cards.

Three symptoms point to a problem: one giant blob of text, missing turns, or something like `{"type": "tool_use", ...}` rendered literally in a text bubble. Each means that your eval runner's trace writer is emitting the wrong format. Fix the trace writer and rebuild `report.html` with `build-report.mjs`. Then click into at least two examples in the Transcripts tab to confirm that they render properly.